An open-source volunteer, Henrik, inherited a project whose development container comes with a version manager for Node.js already set up. He would like to add Anthropic's terminal coding tool, and his question is which copy of Node.js the tool's installer will pick.

The manager in his container is nvm. In containers that have nvm pre-installed, the claude-code devcontainer feature from Anthropic's repository anthropics/devcontainer-features can be used directly, and it uses the existing Node.js installation. Henrik doesn't have to add the separate Node.js feature. The claude-code feature installs the Claude Code CLI globally and requires Node.js and npm in the container, and here it works with the Node.js that is already there.

He adds one entry to devcontainer.json, the file that configures the dev container:

```json
"features": {
    "ghcr.io/anthropics/devcontainer-features/claude-code:1": {}
}
```